**Worked Example: A Data Room Review with Claude**

Suppose a lawyer has to review every contract in a data room. Anthropic's legal industry guide names this as a case for Claude Cowork, which it recommends whenever work covers multiple files, apps or steps. Its other two cases are comparing third-party paper against the firm's playbook and drafting a privacy impact assessment (PIA) from a folder of prior ones.

**The request.** The guide's sample instruction reads: "Review the data room contracts in Box, flag material issues, and produce a diligence summary."

**The tool.** Cowork is a desktop application in which Claude coordinates work across files and apps. It can read and write local documents and call connected services like Box, iManage, NetDocuments and Microsoft 365. It may spend minutes or hours on this one task, and the lawyer reviews the result after it finishes.

**The data.** Connectors give Claude access to matter data. Anthropic lists Box and Datasite for deal rooms and transaction documents, and iManage and NetDocuments for document management. Other matters could draw on other listed connectors: Docusign, Ironclad and Definely for contract lifecycle and drafting, Trellis and Midpage for research and case law, and Everlaw, Relativity and Consilio for e-discovery and review.

**The bounded jobs.** Extracting a clause or auditing defined terms is the type of job the guide assigns to subagents, which are narrowly scoped helpers that Claude can delegate to mid-task. Each has its own context window, system prompt and tool access, and reports back after one job. Anthropic says subagents keep long matters from overloading a single context window and let firms tighten tool restrictions on workflow parts that touch sensitive systems. Plugins can package them with skills and connectors.